A machine operator found oversized holes, had the problem written up, and asks whether the report now counts as final. It does not yet. The `ncr-writeup` skill in Claude for Manufacturing has two approval gates, and the first comes before the nonconformance report (NCR) is final.

At this gate a quality owner confirms four things: the finding, the cited requirement, the suspect scope (how many parts are in doubt) and the containment plan (the actions for each location where suspect parts may be). The NCR records the outcome in its `approval_state` field. That field matters downstream, because the `root-cause-capa` skill blocks anything customer-facing until `approval_state` reads `approved`. The operator's report therefore waits for the quality owner, and the skill says that neither gate is a formality.